A museum's collections developer, Ilse, has written a lookup tool for her Python MCP (Model Context Protocol) server. It only reads records, and she wants to declare that it changes nothing and can be called repeatedly.

The `annotations` dictionary passed to `@mcp.tool`, the tool decorator in the MCP Python SDK's FastMCP framework, carries that information. The Python MCP Server Implementation Guide in Anthropic's mcp-builder skill shows a title and four boolean hints:

```python
@mcp.tool(
    name="service_tool_name",
    annotations={
        "title": "Human-Readable Tool Title",
        "readOnlyHint": True,
        "destructiveHint": False,
        "idempotentHint": True,
        "openWorldHint": False
    }
)
```

"title" is a human-readable tool title. `readOnlyHint: True` means the tool does not modify the environment. `destructiveHint: False` means it performs no destructive operations. `idempotentHint: True` means repeated calls have no additional effect. `openWorldHint: False` means it does not interact with external entities. Ilse sets each value to match what her tool does.